**Two silent assumptions that broke on August 20, 2026**

Some Python applications never set an AWS region because the Anthropic SDK fell back to `us-east-1`. Others called `parse()` on a raw response from the async client without awaiting it. Both habits need fixing for the release of August 20, 2026: configure a region explicitly, since `AnthropicBedrock` started raising an error without one, and write `await response.parse()` for async `.with_raw_response` results. The release in question was v1.0 of the Anthropic Python SDK.